A data scientist signs in with Google in Claude Desktop on 3P on his laptop, then opens a Code session over SSH to a Linux training server. The remote session doesn't pick up his sign-in, and he wonders whether something broke.

His company enabled Sign in with Google through the `inferenceVertexOAuthClientId` key and runs inference on Vertex AI. In that setup the sign-in token stays on the local computer. The same happens when the OAuth scopes are wider than the defaults. Code sessions over SSH use the laptop's sign-in when the provider is Claude Models on Google Cloud with its default scopes.

On Vertex AI, or with wider scopes, each user runs this command on each Linux or macOS host:

```bash
gcloud auth application-default login --no-launch-browser
```

A colleague sharing the server has to run it too, and a second server needs its own run.